**Q: For my first MCP Events subscription I have no cursor. If I send null, do I get the whole history from the beginning?**

You get no history. In the MCP Events extension (SEP-3415, created 2026-10-05), `cursor: null` means "start from now" in every delivery mode: poll, push and webhook. No historical events are replayed.

A cursor is an opaque string, managed by the server, that marks a position in the event stream. In response to `cursor: null`, the server returns a fresh cursor for the current position, which lets your client resume after a disconnect. If the event type does not support replay, the server returns `null` instead.